**I hold the AWS credentials, and my boss is the one allowed to accept Anthropic's terms. How do we split the Bedrock ZDR request between us?**

Use the AWS CLI (2.42.0 or later), which lets you start the request for zero data retention (ZDR) on Amazon Bedrock and hand the rest over. When your boss is ready, turn on outbound identity federation and request access:

```bash
aws iam enable-outbound-web-identity-federation

aws bedrock start-trusted-access-program-account-application \
  --program-identifier anthropic-zdr-platform \
  --region us-east-1
```

Take the `applicationToken` from the response and place it in this link:

```text
https://portal.anthropic.com/partner-login/aws#applicationToken=<application token>
```

Send the link as a secret. It works for an hour. Include the AWS account ID, the Anthropic organization to sign in to, and the instructions for linking the account and accepting the terms in the Verification Portal.